After a quiet stretch, an organization on the Claude API may find that a jump straight back to its earlier peak traffic on a model returns 429 errors. Lower usage brings down the ceiling on how fast token usage can grow. That ceiling is the ramp limit, and it shrinks only so far: a starting amount always remains as its minimum. The minimum holds even when the organization has made no recent use of the model.